**`.nav a` and similar selectors versus the Claude button**

`.nav a` is an example of a site rule that can override the styles of a Claude button in Claude Platform OAuth (beta). The button is an `<a class="claude-button">` element, so a selector for navigation links can match it too. The button then no longer has its specified colors and sizes. The remedy lies in the site's rule, which is rewritten to skip elements with the `claude-button` class.